**Limited networking that still allows packages and MCP servers (Claude Managed Agents, Go)**

*I'd like restricted network access in my agent's cloud environment, but package managers and MCP servers should still be allowed. Possible from Go?*

Yes. In the Anthropic Go SDK, a Claude Managed Agents cloud environment is configured through `anthropic.BetaCloudConfigParams`, which has a `Networking` field. Choose the `OfLimited` variant of that union and turn on its two allowances:

```go
&anthropic.BetaCloudConfigParams{
    Networking: anthropic.BetaCloudConfigParamsNetworkingUnion{
        OfLimited: &anthropic.BetaLimitedNetworkParams{
            AllowPackageManagers: anthropic.Bool(true),
            AllowMCPServers:      anthropic.Bool(true),
        },
    },
}
```

`AllowPackageManagers` permits package managers, and `AllowMCPServers` permits MCP servers. Both values are wrapped with `anthropic.Bool`. The whole struct goes in the `OfCloud` field of `anthropic.BetaEnvironmentNewParamsConfigUnion`, which is the `Config` that you pass when calling `client.Beta.Environments.New` in the `Beta` namespace.